If one law student's work keeps coming back for missing the service requirement, the professor has grounds for a coaching conversation. If the professor keeps editing everyone's demand letters because they run too long, the remedy is an update to `/ramp` for next semester. The first is a pattern in returned items and the second a pattern in edited items. Reading a review queue as teaching data in this way is part of the `supervisor-review-queue` skill in Anthropic's Claude for Law School Clinics (`legal-clinic`) plugin.